`shared/preserved-thinking-migration/prefix_diff.py` takes consecutive Claude API request bodies and diffs them only in the parts that the preserved-thinking check compares: the top-level `system` prompt, the set of `tools`, and the messages before each `thinking` block. That check, on models such as Claude Fable 5.2 and Claude Haiku 5.5, invalidates a thinking block once anything before it is edited. The script names each difference in the API's own vocabulary. It runs on Python 3 with no dependencies and needs no credentials.